**`io.modelcontextprotocol/protocolVersion` in MCP**

`"io.modelcontextprotocol/protocolVersion"` is a required string key in the `_meta` of a Model Context Protocol (MCP) 2026-07-28 request, and it states the protocol version being used for that request. On the HTTP transport the value MUST match the `MCP-Protocol-Version` header; otherwise the server MUST return `400 Bad Request`. If the server does not support the requested version, it MUST return an `UnsupportedProtocolVersionError`.

```json
{
  "_meta": {
    "io.modelcontextprotocol/protocolVersion": "2026-07-28",
    "io.modelcontextprotocol/clientCapabilities": {}
  }
}
```